Priya, a translator, keeps a long note of house rules for one client, plus a glossary and a small checking program. Each time a job for that client comes in, she pastes all three into her chat with Claude. She wants Claude to pick them up by itself when that kind of work appears.

A custom skill for Claude is built for this. It is a folder that contains a `SKILL.md` file of instructions and, optionally, scripts and reference files. Claude loads the skill when a task matches the skill's description. Priya's house rules become the instructions in `SKILL.md`, the glossary becomes a reference file, and the checking program becomes a script.

Custom skills follow the Agent Skills specification, which is published at agentskills.io/specification and gives more in-depth information.